`triggerCommit`, the Tres Finance mutation that starts on-chain data collection, is asynchronous. It enqueues the job, known as a commit, and does not block until the job completes. The `commitId` it returns lets the user or another skill check the status later. According to the `tres-data-collection-commit` skill in the TRES Finance plugin for Claude Code, balances typically appear within a few minutes, while full data collection can take longer depending on history length and the number of wallets.